**Check the owner before planning to suspend a plugin**

Whether a plugin can be paused through the Claude Enterprise Plugins API depends on who owns it. An organization-owned plugin can be withheld and restored later. A plugin belonging to a member has no such option: the API can take it out of use only by deleting it, which cannot be undone. Even that requires a `manual` marketplace. The call involved is `DELETE /v1/organizations/plugins/{plugin_id}`.